Matching companies against an ideal customer profile means filtering them on the traits a target customer should have. In Claude, those traits can be tech stack, location, growth, funding, revenue, headcount and industry. The marketplace connector that offers this kind of company matching is RocketReach, whose listing counts it among the connector's uses.